**Does thinking get its own token pool on Claude Opus 5.6?**

*Go developer here. I assumed `MaxTokens` limits only the visible reply, so I planned to keep 4096 from our Claude Sonnet 5.5 `between_tools` setup.*

Thinking shares that limit with the reply. On Claude Opus 5.6, thinking tokens count toward `max_tokens`, which the Go and C# SDKs call `MaxTokens` and the Java and PHP SDKs call `maxTokens`.

Your 4096 was chosen for `between_tools`, a Claude Sonnet 5.5 mode that turns off up-front thinking. Claude Opus 5.6 rejects that mode with a 400 error and has thinking on for every request, so the limit now has to cover thinking as well as the answer. Raise it when you port the request, for example from 4096 to 16000.